How much of a workbook should an audit examine? A user may want only the highlighted range checked, only the active sheet, or the entire workbook with tests for balance sheet balance, cash tie-out, roll-forwards and logic sanity. These three options are named selection, sheet and model. If the user hasn't stated one, Claude is told to ask before starting; a stated scope is simply used. This is the first step of the `audit-xls` skill, part of the earnings-reviewer plugin in anthropics/financial-services on GitHub.